**`expires_in` from the Anthropic token exchange: timestamp or milliseconds?**

Neither. It is a duration in seconds, telling you how long the token lasts. When Workload Identity Federation (WIF) accepts the identity token from your GitHub Actions job, the exchange returns two values worth knowing. The `access_token` field holds the short-lived Anthropic credential used to call the Claude API, and it begins with `sk-ant-oat01-`. The `expires_in` field gives that credential's lifetime as a number of seconds.

Seeing the `sk-ant-oat01-` prefix tells you the exchange succeeded. A denied attempt looks different: a `401` `authentication_error` with the message `Authentication failed`. If you use an Anthropic SDK client, you rarely handle `expires_in` yourself, because the SDK refreshes the access token automatically before it expires.